**How to run a Lattice job through the Strand AI connector in Claude**

The Strand AI connector lets a researcher work in Claude with Lattice, which predicts protein-marker channels from H&E histology slides. The steps below follow a slide from upload to results and name the connector tool that matches each step.

1. **Check the slide and the purpose.** Slides must be de-identified. The connector is for research use only and is not for clinical or diagnostic procedures.
2. **Upload the whole-slide image.** The tool is `upload_sample`.
3. **Browse what is available.** Samples can be viewed with `list_samples` and `get_sample`, and the available markers with `list_markers`. Reads and marker discovery cost no credits.
4. **Estimate the credits first.** A dry-run estimate shows the credits a job would need before anything is submitted, and the estimate itself is credit-free.
5. **Submit the inference job.** A real submission through `submit_job` reserves the displayed estimate.
6. **Look up or stop the job.** The connector provides `get_job` and `cancel_job`.
7. **Request cell segmentation if it is wanted.** Segmentation, through `segment_sample`, is credit-free.
8. **Download the output.** With `download_results`, results come in OME-Zarr or OME-TIFF format.

These steps use nine of the connector's ten tools. The tenth is `update_sample`. Step 5 is the point at which credits are committed, so the estimate in step 4 is the figure to review before going ahead.